A command in Claude Code is any input that starts with `/`. Built-in commands control the session, while custom commands are skills (packaged instructions for a workflow) that a team defines at this path:

```
.claude/skills/<name>/SKILL.md
```

The legacy `.claude/commands/` path still works. Typing `/` on an empty prompt shows every command in your setup, including custom, plugin and MCP-provided ones, and `/help` lists the available commands too. A few commands vary by platform and plan.